A developer without Admin permission can still get OpenTelemetry traces of requests to Claude. The route is through code: after installing the Anthropic SDK, the developer registers a tracer provider. This option is called SDK tracing, and its required permission is none. It traces clients that use the SDK, including their Messages API requests and token usage.